A Claude Managed Agents session that is waiting on your code reports itself as idle, so a Go loop that quits on every idle event would leave too early. The stop reason `requires_action` marks this waiting state. Keep reading when you see it, and exit only when `StopReason.Type` on the Go SDK's beta type `anthropic.BetaManagedAgentsSessionStatusIdleEvent` holds something else.

```go
events:
for stream.Next() {
    current := stream.Current()
    switch event := current.AsAny().(type) {
    case anthropic.BetaManagedAgentsSessionStatusIdleEvent:
        if event.StopReason.Type == "requires_action" {
            continue // waiting on you
        }
        break events
    }
}
```